**We set a finite custom conversation retention period in Claude Enterprise. Does it override the default for Compliance API session data?**

For local sessions (those run on users' machines), yes. Anthropic holds them for 6 years by default, but when your organization has a finite custom conversation retention period, that period applies instead. In organizations with HIPAA readiness enabled, local sessions are held for 30 days.

Don't carry the 6-year figure over to remote sessions, which run in the cloud: Anthropic holds those too, but they have no default period. OpenTelemetry logging for Cowork and Claude Code is a separate matter, since that data lives on your own infrastructure and follows whatever policies you set.